The MCP Apps Working Group (WG), which maintains the interactive UI extension of the Model Context Protocol (MCP), uses tiered decision rights. Technical design within scope is settled by WG consensus. Additive spec changes need WG consensus and then Core Maintainer approval. Breaking or fundamental spec changes need WG consensus, then Core Maintainer approval plus wider review. Expanding the group's scope requires Core Maintainer approval.